**Q: Am I right that the redesigned Claude projects come with a price increase on Team and Enterprise?**

No. Anthropic's November 30, 2026 announcement of the beta says prices don't change on either the Team or the Enterprise plan. The thing to watch is consumption: a redesigned Claude project, where Claude runs work in parallel threads from one conversation, uses plan limits faster than a single chat does. Billing depends on where the project was created. A project created from the Chat tab is billed as Cowork, and one created from the Code tab is billed as Claude Code.